Organizations that handle protected health information (PHI) and reach Claude through AWS have an Anthropic arrangement open to them, provided that they use the offering where Anthropic is the data processor. That offering is Claude Platform on AWS, and the arrangement is HIPAA readiness, available subject to the requirements documented for that platform. On Amazon Bedrock the cloud provider is the processor, so Bedrock's compliance policies describe the equivalent controls instead.